When a user pastes a link and asks Claude to summarize the article behind it, Claude needs the page's actual text. A message like "Summarize this article: `<url>`" names one particular document, and that specificity is what prompts retrieval. The same holds if the address turned up earlier in a tool result instead of being typed by the user. In the Claude API, the feature that does this retrieval is the web fetch tool, named `web_fetch`, which has to be included in the Messages API request.